Starting a new autonomous penetration test, looking back over earlier test results and confirming that a remediation worked are separate tasks, and one plugin in the Claude marketplace covers all three for NodeZero. That plugin is Horizon3 NodeZero. With it added to Claude, a user can kick off NodeZero autonomous pentests, search and analyze past pentest results, and verify that issues were remediated.